**Decision guide: does this option combination reach the report?**

These questions follow a combination through the configuration interaction audit, the third stage of the attack-surface-analysis skill in the Claude Security plugin for Claude Code.

**Is the option security-relevant?** Look at its read sites and ignore its name. It is relevant if its internal variable appears in a guard on an enforcement path, gates initialization that enforcement depends on, or feeds data that enforcement consumes. Do not dismiss options called debug, compat, legacy, performance or test, which frequently qualify. Record the reasoning either way, including exclusions.

**Does code connect the options?** If not, the combination is not analyzed. If so, record the connection with the code behind it. Move from a pair to a triple only when analyzing the pair exposes a third option term in the same guard.

**Did the developer anticipate it?** A combination that is rejected, warned about or documented is known: record it as covered and move on. An assignment the code requires excluded, yet accepted with no error, warning or documented description, is an inconsistent-combination finding.

**What is its traced consequence?** An implicitly disabled security feature is reported under class 1, implicit disabling combinations. The remaining consequences are an enabled feature made unusable with its code still reachable, attack surface left reachable, and an undefined winner between mutually exclusive features.

**Is the trace complete?** If it is not, the candidate is unproven. List it apart, with the obstacle that blocked the trace, and leave it out of every claim and count.

**Was it confirmed?** Send it to a clean agent with the exact option names and values, the claimed joint effect and the affected enforcement point, withholding the trace and notes. Confirmed findings enter the report and counts; refuted or unresolved ones are recorded separately.